**Q: Can Claude itself pick whether a command runs in the background? It knows better than my code which scripts are long.**

Yes, through an input that you define. Async tools on the Claude Messages API have no marker in the tool definition, so add your own input, such as `run_in_background`, and check it when a call arrives:

```json
{ "type": "tool_use", "id": "toolu_05", "name": "run_script", "input": { "run_in_background": true } }
```

When Claude chooses it, answer with a `tool_result` whose `status` is `"running"`, and send the output later in another result for the same call. The input is only a signal to your code, and the running result is what makes the call async. Your requests also need the `wait_20261101` tool in `tools`.